# Decision guide: which beta features are available where you run Claude

Teams that run Claude through a cloud platform should check these beta features against their platform.

**You want agents run by AWS.** Claude Managed Agents arrived in beta on Amazon Bedrock on December 1, 2026. In this offering AWS is the operator, usage is billed by AWS, and access is controlled by AWS IAM.

**You want resources defined as code.** The Terraform provider for Claude Platform is in beta and installs from the Terraform Registry under the source address `anthropics/anthropic`. It handles organization resources, such as workspaces, service accounts, Workload Identity Federation issuers and federation rules, and Claude Managed Agents resources, such as agents, environments, vaults and skills. Coverage varies on the cloud offerings:

| Platform | What the provider manages |
|---|---|
| Claude Models on Google Cloud (Anthropic managed) | Many of these resources |
| Claude Platform on AWS | Many of these resources |
| Claude Managed Agents on Amazon Bedrock | Agents, memory stores and memories |

**You want Enterprise Frontier Safeguards (EFS).** EFS is Zero Data Retention (ZDR) for eligible organizations that use Claude's most capable models. The beta launched on Claude Platform, Claude Platform on AWS, and Claude Models on Google Cloud (Anthropic managed). Under EFS, Anthropic doesn't retain prompts and responses. Encrypted copies, named Sealed Safety Data, are sent to a bucket in your own cloud account.

**You use EFS with a project on Google Cloud's Agent Platform.** The data controls API, also in beta, is the way to set which Cloud Storage buckets and Cloud KMS keys EFS uses for that project. Allow for an approval step in the schedule, because Anthropic must approve setting a key or a bucket.